**Checklist: getting a stored version's skills registered**

Storing files and registering their skills with claude.ai are separate steps in the Claude Platform Plugins API, and the second is what lets members use the skills. The error `registration_pending` reports that the first finished and the second did not. Only uploads to a plugin that is not pinned (fixed to a chosen served version) can return it.

1. **Upload identical files.** Neither `x-should-retry: false` nor a scan still `processing` is a reason to hold back.
   - From Create a plugin: add a version to `details.plugin_id`. Resending the create yields `409 plugin_name_taken`.
   - From Create a version: `details.plugin_version_id` names what was stored. Honor `retry-after` if present, then repeat the request.
2. **Accept the side effect.** One more identical version is stored and normally served at once, so members can lose the plugin through content scanning.
3. **On success,** continue with the version in that response.
4. **On another `registration_pending`,** read `x-should-retry`. `true` marks a temporary failure: wait for `retry-after` and return to step 1, capping the attempts because versions accumulate. `false` means stop and send support the `request_id`.
5. **After stopping,** you can set `served_version_id` to an earlier version that worked. Its skills are registered again, and the plugin is pinned for good.

Registration can also be incomplete after other upload failures, and no field reveals it. If skills are unusable and both the scan and the installation settings are ruled out, run this checklist for an unpinned plugin. For a pinned one, upload a new version and set `served_version_id` to it, because neither the upload nor reselecting the served version registers anything.